Extending to everyone the execution power that Claude Code gave developers is the purpose Anthropic assigns to Cowork. The company tells this as a progression in three stages: first Chat, which changed how people get answers, then Claude Code, which transformed how developers build software, and now Cowork. Anthropic labels the progression the Chat → Code → Cowork evolution and presents it in its webinar "The Future of AI at Work: Introducing Cowork".